Incremental cache hits are a property of multi-turn prompt caching in the Claude API. A `cache_control` breakpoint set on an earlier turn stays valid as a read point, meaning a position up to which cached content can be reused, after new turns are appended behind it. Appending leaves the bytes before that breakpoint unchanged, so the prefix still matches. Hits therefore accrue turn by turn while the conversation grows.